**Q: The tool name `code_execution_20260120` looks like January 2026 to me. Does that mean any Anthropic Python SDK from January supports it? Same question for the 20260318 web fetch tool.**

No. The digits in a tool's name do not tell you when the Anthropic Python SDK added support for it. Support for the `code_execution_20260120` tool arrived in version 0.110.0, released on 2026-06-18. Support for the 20260318 web fetch tool arrived in version 0.113.0, released on 2026-06-29. Both landed in June 2026, months after the dates their names suggest, so check your installed version against 0.110.0 and 0.113.0 rather than against the tool names.